`purview_sensitivity_labels` is the object in which Anthropic's Compliance API returns the Microsoft Purview sensitivity labels that a file had at upload (beta, Claude Enterprise organizations). Its `type` says whether Anthropic read the labels, and its `labels` array lists the ones found.

```json
{
  "purview_sensitivity_labels": {
    "type": "found",
    "labels": [
      {
        "label_id": "1e5447a7-0548-4856-b1af-4c253c3ad016",
        "entra_tenant_id": "f44a5b26-9898-45b5-9cf1-e62a1a758d3c",
        "set_at": "2026-09-30T14:02:11Z",
        "has_protection": false
      }
    ]
  }
}
```

The entry shown has four fields: `label_id`, `entra_tenant_id`, `set_at`, and `has_protection`.